**Are the four 403 codes the only errors when listing Claude Tag Slack workspaces?**

*I handle `api_key_scope_missing`, `claude_tag_writes_not_enabled`, `compliance_configuration_restricted` and `organization_level_scoped_api_key_required`. Done?*

Not quite. Those four are the codes specific to List Slack Workspaces (`GET /v1/organizations/claude_tag/slack_workspaces`) in the beta Claude Tag part of the Claude API. Each has status 403 and appears in `error.details.error_code`. On top of them, this method can return the general HTTP errors, as any Claude API method can. Keep a fallback branch for failures that match none of the four codes. As one example of a different status, a request with `include_inherited=true` fails with 503 when a settings level could not be read.